**Who authenticates callers, and where sessions are kept**

A hosted Claude Agent SDK agent should not be the component that checks who is calling it. In the architecture laid out by the Claude Cookbook on May 22, 2026, that responsibility belongs to a layer in front of the agent container, the gateway, which every caller passes through. Conversations need to outlast restarts as well, so the container writes its session transcripts to a persistent location, `/data`.